Not every turn that continues on the Claude API needs tool results. If a server-side tool runs into its iteration limit, a hand-written Python streaming loop only has to record what the assistant produced and send the request once more:

```python
messages.append({"role": "assistant", "content": response.content})
continue
```

These lines belong before the code that collects tool calls from `response.content`, so the case is settled without looking for anything to execute. The condition that triggers them is `response.stop_reason == "pause_turn"`.